`PDFDocument.create()` in the JavaScript library pdf-lib starts a new PDF from scratch. After awaiting it, code embeds fonts with `embedFont`, passing `StandardFonts.Helvetica` or `StandardFonts.HelveticaBold`. A page of A4 size is added with `addPage([595, 842])`, and `page.getSize()` returns that page's `width` and `height`. The PDF skill reference in Anthropic's anthropics/skills repository opens its invoice example with these calls:

```javascript
import { PDFDocument, rgb, StandardFonts } from 'pdf-lib';

async function createPDF() {
    const pdfDoc = await PDFDocument.create();

    const helveticaFont = await pdfDoc.embedFont(StandardFonts.Helvetica);
    const helveticaBold = await pdfDoc.embedFont(StandardFonts.HelveticaBold);

    const page = pdfDoc.addPage([595, 842]); // A4 size
    const { width, height } = page.getSize();
}
```